A drone hobby shop is building the screen that shows where each answer came from, and its tester needs fake replies before the backend exists. She guessed at a shape with `url` and `quote` keys, and nothing matched once real traffic arrived.

The backend sends shop guides to Claude as `search_result` content blocks in the Messages API, with `citations.enabled` set to `true` because citations are off by default. A citation pointing at such a block has exactly seven fields, so her fixture should copy this shape:

```json
{
  "type": "search_result_location",
  "source": "kb://propeller-guide",
  "title": "Choosing Propellers",
  "cited_text": "Replace any propeller that shows a crack.",
  "search_result_index": 0,
  "start_block_index": 0,
  "end_block_index": 1
}
```

The `type` value is always `"search_result_location"`. `source` and `title` identify the document, `cited_text` holds the quoted blocks, and the three integers locate the result in the request and the blocks inside its `content` array.